**Code review: Admin API payloads for an Okta-backed service**

A teammate submitted the Anthropic half of a Workload Identity Federation (WIF) setup, in which a workload trades an Okta-signed JSON Web Token (JWT) for a short-lived Claude API access token. The pull request noted that the workload requests tokens from `https://acme.okta.com/oauth2/v1/token`.

**Comment 1 (blocking): wrong authorization server.** That path contains no authorization server ID, so it belongs to the Okta org authorization server. Okta publishes no signing keys for tokens that this server issues directly, and external parties therefore cannot validate them. Switch to a custom authorization server; the built-in `default` server qualifies.

**Comment 2: issuer URL.** After the switch, the issuer follows the pattern `https://<your-domain>.okta.com/oauth2/<auth-server-id>`, or ends in `/oauth2/default` for the built-in server. The revised federation issuer:

```json
{
  "name": "okta-prod",
  "issuer_url": "https://acme.okta.com/oauth2/aus1a2b3c4d5e6f7g8h9",
  "jwks": { "type": "discovery" }
}
```

Discovery mode is the right setting. Anthropic reads Okta's `.well-known/openid-configuration` document and downloads the key set (JWKS) from the `jwks_uri` listed there.

**Comment 3 (blocking): audience.** The draft used a team-specific audience on the Okta server. Anthropic checks the `aud` claim against one fixed value, `https://api.anthropic.com`, so the custom authorization server's audience has to be exactly that.

**Comment 4: federation rule.** The rule below is approved once the placeholders are filled in. Its `subject_prefix` holds the Okta service app's Client ID, which is the value of the token's `sub` claim.

```json
{
  "name": "okta-pipeline",
  "issuer_id": "fdis_...",
  "match": {
    "subject_prefix": "0oa1b2c3d4e5f6g7h8i9",
    "audience": "https://api.anthropic.com"
  },
  "target": { "type": "service_account", "service_account_id": "svac_..." },
  "workspace_id": "wrkspc_...",
  "oauth_scope": "workspace:developer",
  "token_lifetime_seconds": 600
}
```